Notifications, workflows, integrations and automation are the four headings under which common Zoom Team Chat use cases can be sorted. A CI/CD build alert counts as a notification, a task assignment as a workflow, an LLM-powered assistant as an integration, and an auto-response as automation. This four-part grouping comes from the `build-zoom-team-chat-app` skill, which belongs to the partner-built Zoom plugin for Claude in the GitHub repository `anthropics/knowledge-work-plugins`.